**The Verification Test: setup**

The Verification Test is an exercise in Claude Academy's Next Token Prediction lesson. It begins with the learner picking the task from their task list where they are most confident in their domain expertise, since they must be able to verify what the AI returns. The learner then writes down five specific, checkable facts that they know are accurate and can confirm independently. Examples include a person's job title, a publication date, a statistic, a product specification, a direct quote and a URL.